OAuth tokens or billing access can survive an unlink that appears to have succeeded. The sequence is a `503` on the first attempt, then a retry more than a day later. That retry can answer `200` with an empty list, and it doesn't revoke the remainder of the connections that the failed request ended. A retry with backoff inside the first day does work, at the price of also ending a connection the customer created since. Both behaviors belong to the Claude API unlink endpoint, `POST /v1/user_profiles/{id}/unlink`, in Linked billing under the Claude Platform OAuth beta.